**Q: I just want my Managed Agents session to work on an open-source GitHub repo. I assumed every mounted repository needs an authorization token. Do I have to create one?**

Not for a public repository. Version 1.5.0 (2026-09-10) of the Anthropic Python SDK added support for mounting public GitHub repositories in Managed Agents sessions without an `authorization_token`. The change was stated for public repositories only, so don't read it as covering private ones.

That version brought a second Managed Agents feature as well: it added auto mode tool permissions for Managed Agents.